Claude for Manufacturing's `shared/replies.md` fixes the publishing order for a run that produces its own result, such as a dashboard, a register or a report page, and also saves one of the three memory pages (setup, rates or Open work). The memory page is saved first and the result is published last, because the person sees the artifact published last. When that order can't be kept, the skill finishes by opening the result with the `Artifact` action `open` and ends the reply with the result's link. It never ends on a memory page unless saving that page was the whole request.